When many agents fan out across a legacy system, a user can follow them by colour: blue for a few seconds where Claude or one of its agents reads, yellow where it writes. What lights up are tiles, one per module, whose size reflects lines of code and whose own colour, explained in a legend below, marks the module's progress. They are arranged by business area, falling back to directories before a map exists. Together they form the map in the live progress pane of Claude Code's code-modernization plugin.